# Undoing the temporary measures after a restore: when, and by whom

A database restore of self-hosted Claude Managed Agents leaves temporary pauses and settings behind. Each has its own condition for removal.

**An agent paused only to clean up its sessions.** A `running` session accepts neither archive nor delete, and an `idle` one holding a queued message can refuse the archive, so you pause the agent and retry at `paused`. Interrupting is the wrong tool, as the agent can answer a queued message again. Unpause that agent after the last archive and delete if you read the agent list before the restore and neither noted nor archived it.

**An agent caught in a blanket pause.** When the list was readable only after the restore, it lacked newer pauses, so you noted the `pausing` and `paused` agents and paused everything, archived agents too. Release an agent you didn't note only when you're sure that it wasn't paused before.

**A paused scheduled deployment.** Its creator decides. Ask them to unpause the ones still wanted.

**The `_upgraded` database.** It holds client writes made after the backup. Drop it when you no longer need them. Files API users also run `cma-server files audit` to list files with missing contents.

**Workspace retention at `0`.** Leave `CMA_SANDBOX_WORKSPACE_KEEP` or `dispatcher.retentionDays` alone until your usual limit has elapsed since the restore; some older releases also require waiting for the next upgrade. Restoring the limit removes `/workspace` from sessions idle beyond it, so reset the idle time of those you unpaused beforehand. With no noted value, delete the setting from `.env` to get the default, or keep the default `0` on Kubernetes.